**Comparing the tool families of the Fourthwall plugin for Claude**

Fourthwall's listing in the Claude marketplace names the tools that come with its merch plugin. Sorted by name, the tools below fall into three groups that differ in size and spelling.

The image and brand group has eight members. Two are written with hyphens and no prefix: `analyze-image` and `confirm-image-upload`. The other six use underscores and form two matching trios, each a base name with a `_start` and a `_status` companion. These are `brand_analyze`, `brand_analyze_start`, `brand_analyze_status`, and then `brand_extract_assets`, `brand_extract_assets_start`, `brand_extract_assets_status`.

The checkout group counts eleven tools, all spelled with underscores. The base tool is `checkout_session`. Two names refer to an editor, `checkout_session_editor_init` and `checkout_session_editor_save`, and two end in status, `checkout_session_status` and `checkout_session_payment_status`. The remainder are `checkout_session_add_product`, `checkout_session_blanks`, `checkout_session_checkout`, `checkout_session_colors_save`, `checkout_session_detail_previews` and `checkout_session_retry`.

The ecommerce group mixes both styles, joining the prefix `ecommerce` with an underscore and hyphenating the rest. It includes `ecommerce_activate-promotion`, `ecommerce_add-design-region`, `ecommerce_add-draft-colors`, `ecommerce_add-draft-sizes` and `ecommerce_apply-draft-to-product`.

Alongside the tool names, the listing describes a selling side of the plugin. A user can offer products online or run a campaign with Fourthwall, and can handle promotions, follow orders and check what is selling, all from the Claude chat.